The repository of a museum audio-guide script generator contains a spreadsheet of Claude API timings from last quarter. To save effort, a new contributor plans to time only the modified code, from a different machine, and set the results against that spreadsheet.

Such a comparison is invalid under `/claude-api latency-optimize`, the latency workflow in the claude-api skill. Latency varies with traffic load and time of day, so an earlier number cannot serve as the baseline. The rule is to compare within one run: the current setup is timed beside the change, on the same tasks, from the same client. For the audio-guide project, that means one session on one machine in which both the unchanged and the changed code process the same set of exhibits. The old spreadsheet stays out of the verdict.